**Q: If I sign a developer out with the beta Users API, Claude Code on their machine will have to log in again, yes?**

That's right. On the Claude platform, Sign Out User ends the OAuth tokens that were issued to the member for this organization, so apps such as Claude Code must sign in again:

```
POST /v1/organizations/users/{user_id}/sign_out
```

Note the scope. The OAuth tokens it ends are the ones issued for this organization. The same call also ends the member's sign-in sessions and removes their trusted devices wherever they use Claude, including other organizations and individual plans. The developer remains a member of the organization throughout.